Three hours of deleting fields have not helped. A developer prototyping a knitting-pattern converter on Claude Opus 5.6 has stripped the request to its minimum, and the Claude API still returns a 400 every time.

When every request fails regardless of content, the payload may not be the problem. An organization set to zero data retention (ZDR), or to retention below 30 days, gets a 400 on every request to Fable 5, 5.1 and 5.2, to Mythos 5, 5.1 and 5.2, and to Claude Opus 5.6 unless the organization is authorized.

The direct fix is a model without the retention requirement:

```json
{"model": "claude-opus-5-5"}
```

The other route is turning retention on, which is a choice for the user to make.